# Worked Example: Adding Up the Claude Cowork Category Shares

**Problem.** Anthropic sampled Claude Cowork sessions from May 11–31, 2026 and classified them into 20 categories of work. How concentrated was usage, and what can the totals be used for?

**Step 1: List the top eight shares.**

| Category | Share of sampled sessions |
|---|---|
| Business process and operations | 33.4% |
| Content creation and copywriting | 16.4% |
| Software development | 8.7% |
| DevOps and infrastructure | 7% |
| Research and intelligence | 6.4% |
| Data analysis and business intelligence | 5.8% |
| Document processing and extraction | 4.1% |
| Sales and revenue operations | 4% |

**Step 2: Add them.** The first two give 33.4 + 16.4 = 49.8%, or roughly half. All eight published figures sum to 85.8%, which leaves about 14.2% for the other twelve categories.

**Step 3: Check the remainder.** Anthropic reported that every other category came in under 4%. Three examples are personal assistance (3.8%), education (2.4%) and meeting intelligence (1.8%), which together make 8.0%.

**Step 4: Ask why the leader is so large.** Business process and operations, a third of the sample, covered reconciling spreadsheets, building onboarding checklists and pulling scattered updates into one report. Anthropic's explanation was that such tasks span many roles, finance, HR and administrative jobs among them.

**Step 5: Note the limit.** These sums describe proportions only. Anthropic capped collection at a fixed maximum number of sessions per hour instead of taking a fixed percentage of traffic, so none of the figures is an absolute volume of Cowork use.